The velocity reference of the inventory-planner skill, in Anthropic's small-business plugin, lists four readings of the gap between an item's 7-day and 28-day velocities (units sold per day over each window). Roughly equal rates mean steady sales, so the plan uses the 28-day rate. A much higher 7-day rate means an upward trend or one bulk order, and the order detail is checked before it is believed. A much lower one means cooling or a mid-week stockout, which calls for checking whether stock was available all week. Zero over 7 days with positive 28-day sales means sales stopped or stock ran out, so stock history is checked before calling the item dead.